**We deployed `inferenceIdpOidc`, but it does nothing for our Bedrock users or for people on Claude Desktop. Bug?**

Neither case is a bug. `inferenceIdpOidc` is the managed Claude Code setting (v2.1.347 or later) for signing in to an LLM gateway with company accounts. Whenever a cloud provider is selected through a variable such as `CLAUDE_CODE_USE_BEDROCK`, Claude Code disregards the key, which accounts for your Bedrock users.

Claude Desktop is a separate matter. It ignores Claude Code's key and looks for a key with the same name, `inferenceIdpOidc`, in its own configuration. Set it there for the Claude Desktop users.